# Comparing Recipes 00, 01 and 02 of the Claude Agent SDK Cookbook

The first three notebooks in the `claude_agent_sdk` directory of Anthropic's claude-cookbooks repository each build a different kind of agent with the Claude Agent SDK.

| Recipe | Title | What it builds | Companion code |
|---|---|---|---|
| 00 | The One-Liner Research Agent | A research agent in a few lines of code | `research_agent/` |
| 01 | The Chief of Staff Agent | An AI Chief of Staff for a startup CEO | `chief_of_staff_agent/` |
| 02 | The Observability Agent | An agent that takes part in DevOps workflows | `observability_agent/` |

Recipe 00 is the introduction to core SDK concepts. Its agent researches with the WebSearch tool and gains multimodal capabilities from the Read tool. The notebook teaches the agent loop through `query()` and async iteration, keeps conversation context with `ClaudeSDKClient`, and specializes the agent through system prompts.

Recipe 01 shifts the emphasis to architecture. It showcases advanced SDK features for production environments and demonstrates agent designs that have governance, compliance and specialized expertise.

Recipe 02 goes beyond local capabilities by connecting the agent to external systems through the Model Context Protocol (MCP). Two servers supply its tools. The Git MCP Server has 13+ tools for repository analysis and version control, and the GitHub MCP Server has 100+ tools for integration with the GitHub platform.

All three recipes ship companion code, and using it outside the notebooks is optional. To do so, start Python from the `claude_agent_sdk/` directory, which lets the companion packages resolve as imports.